**Q: My "skill was invoked" check shows `scored: false` in the plugin eval results. That's a bug, surely? Every grader is supposed to count.**

It's intentional. In a two-arm `claude plugin eval` run, Claude Code runs each case with the plugin loaded (the with-arm) and without it (the without-arm), and reports `Δ`, the first score minus the second. A check like "the skill was invoked" can never pass without the plugin. Counting it would push the without-arm toward zero and inflate `Δ`. To keep the arms comparable, Claude Code excludes such graders from the score in both arms and reports them in the with-arm as pass/fail indicators only. They are scored if every grader in the case is excluded, if you set `arm: both` on the grader, or under `--ablation none`.